**More reps are needed, but the budget was already agreed**

Partway through setting up an eval hill-climb for a Claude API app, a change in reps or in the data split pushes the total past what the user approved. Quietly dropping cases to get back under the limit is not allowed. Tell the user first, then continue. The cost estimate's rounds, reps and case count have to match the real runs, and the loop's default is to run the same set of cases in every round.